Staff at a trade association read briefings that a Claude Fable 5.1 assistant compiles from retrieved regulatory notices. Their feedback lists four issues: paragraphs are heavy going, a chat answer comparing five deadlines came as unbroken prose, one summary repeated a notice word for word without quotation marks, and late in a long session the assistant lost a scope decision made early on.

All four are known for Claude Fable 5.1. Its prose can run long and dense, its chat replies can carry less structure than the content needs, and its summaries can reproduce retrieved wording without marking it as a quotation. The fourth points to client-side compaction, where the app has the model summarize earlier conversation. Those summaries can drop constraints, decisions or exact details, and the remedy is to tell the model what to preserve in them.